**A Zed keymap that reads fine but doesn't parse**

Suppose Zed's `keymap.json` contains a syntax error, or its top-level value is something other than an array. Claude Code can read such a file, yet it can't interpret the contents as a list of keybinding blocks, even though it tolerates trailing commas and `//` comments. Repairing the syntax or making the top level an array resolves the problem, after which you rerun `/terminal-setup`. Until then the command changes nothing and reports `Your Zed keymap isn't a readable list of keybindings, so it was left unchanged.`